**Tool blocks that survive a Claude Desktop relaunch**

Tools and rules that an organization blocked through its bootstrap server, the HTTPS endpoint that sends Claude Desktop its per-user settings, can remain blocked at the next launch before any new response is applied. The device remembers them in its saved record as the list from `disabledBuiltinTools`, which is consulted only when the device's own configuration leaves that key unset. Some restrictions from a response still awaiting a restart can be remembered the same way, and so can a value of `true` for `skipWebFetchPreflight`. Signing out removes the whole record.